**Trying to work out when a teammate last changed our agent. Can the Java SDK show me dates per version in Claude Managed Agents?**

Yes. Claude Managed Agents (beta) creates a new version whenever an update changes an agent, and you can list those versions by agent ID. Each entry exposes its version through `version()` and its update time through `updatedAt()`. Calling `.autoPager()` on the list result lets an ordinary for-each loop walk through all of them:

```java
for (var version : client.beta().agents().versions().list(agent.id()).autoPager()) {
    System.out.println("Version " + version.version() + ": " + version.updatedAt());
}
```

Note the path: `versions()` hangs off `client.beta().agents()`, and `list` takes `agent.id()`. The loop prints one line per version, and you can compare the times from there.